A radio host's assistant runs a notebook that asks Claude for interview questions, and the output looks too cramped to scan quickly before going on air. The Claude Cookbook Deepgram notebook, published April 10, 2024, spaces the questions out with plain Python after its `client.messages.create` call in the Anthropic Python SDK. It first joins the response's text blocks into one string, then splits that string at each blank line with `content.split("\n\n")`, and prints every part followed by an extra line break:

```python
content = "".join(block.text for block in response.content if block.type == "text")

parts = content.split("\n\n")

for part in parts:
    print(part)
    print("\n")
```

Here `response` is the object that `client.messages.create` returned. If the cell succeeds, the assistant sees a list of interview questions based on the original audio file, with added space after each part.